Self-hosted Claude Managed Agents is available on request: to get access, contact your Anthropic account team. Access is tied to a Claude Console organization, so someone who belongs to an organization that already has it can sign in to the Claude Console at https://platform.claude.com and switch to that organization.